**When a Claude response opens with a tool call and no thinking**

A Claude API response that begins directly with a tool call and has no thinking block is the expected result when adaptive thinking is on and the request requires a call. The request is valid, but no reasoning block precedes the call. Some models behave differently: they don't support this kind of request and reject it each time it is sent. The configuration behind both outcomes is `tool_choice` set to `any` or `tool`, known as forced tool use.